Lazy AI's platform, which uses Claude to turn conversational prompts into web applications, has been used to create a diverse set of apps. Anthropic's case study of the company gives three examples of what was built on it: WhatsApp reminder bots, AI image generators and custom search engines. The study presents this range as a result of democratizing web development.